**How do I watch what a Claude Managed Agents session is doing as it happens? I already have the session ID.**

Open the Stream Events endpoint, which belongs to the beta part of the Claude API. It is a GET request, and the session ID goes in the path as the `session_id` string:

```http
GET /v1/sessions/{session_id}/events/stream
```

The response is a stream of server-sent events for that session. Each item has the type `BetaManagedAgentsStreamSessionEvents`, a union of many event objects. Among them are user messages, agent messages, tool calls and their results, and session status changes. Because one connection carries all of these kinds, your client needs to work out which event object it has received before handling it.